**`resumption_token_invalid` and `resumption_request_changed` share a remedy**

Both of these 400 codes from Resumable Messages (beta on Claude Platform) are resolved with the resumption token you already hold. `resumption_token_invalid` means that the token is malformed or that Anthropic didn't issue it, and the fix is to send the token unchanged. `resumption_request_changed` means that a field, a beta header, the user profile or a block differs from what the token allows, or that `max_tokens` is too low. A change in key order can count as a difference too. Correct the request, then send it with the same token.